Imagine a prompt for summarizing support tickets in which every sample ticket is about billing and every sample summary opens with the same phrase. Current Claude models, such as Claude 4.6 and later models and Claude Haiku 4.5, could pick up a pattern there that nobody intended. A stronger set varies its samples and includes edge cases, while each sample still closely resembles the tickets the application really handles. These two requirements for examples in a Claude prompt are called diversity and relevance.